Several engineers tell Odette, who administers her company's developer tools, that they can no longer reach their desktop coding sessions from other devices. The feature involved is Claude Code Remote Control, and an organization's policy can restrict it in two ways.

Policy can block it. Users then see `Remote Control is disabled by your organization's policy` or `Remote Control was turned off by your organization's policy`.

Policy can also require Trusted Devices. A user whose device is not enrolled sees `Your organization requires Trusted Devices for Remote Control, but this device is not enrolled`. A related message, `Trusted devices now required — run /remote-control to start a new session`, carries its own instruction.

Odette asks each engineer for the exact text. Those who report the last message start a new session by running this in Claude Code:

```
/remote-control
```